Checkpoints you load from disk are subject to checks of their own when verifying Anthropic's beta Access Transparency transparency log. If the file's origin belongs to some other organization, verification fails, whether the file arrived through `--from` or `--from-trusted`. If the file came through `--from`, its signature must also verify under the release's built-in ECDSA key. Either problem makes `axt-verify` report a verification failure with exit status `1`.